The Helm removal of an old Claude Enterprise MCP tunnel marked "This is a beta tunnel" scales the deployment to zero, waits up to 330 seconds for the gateway pods to be deleted, and uninstalls only when that wait succeeds.

```bash
kubectl -n mcp-tunnel scale deployment/mcp-tunnel --replicas=0
kubectl -n mcp-tunnel wait --for=delete pod --timeout=330s \
  -l app.kubernetes.io/instance=mcp-tunnel,app.kubernetes.io/component=gateway &&
  helm uninstall mcp-tunnel -n mcp-tunnel
```

Repeat it for each install of the old tunnel, using that install's own name, which is `mcp-tunnel` by default. Naming `mcp-tunnel-3` would act on the new install.